**Reading hook results in the Claude Code transcript**

Red in the Claude Code transcript marks a hook failure, which was previously grey, and yellow marks a hook that stops Claude; the reason is printed beneath each. An exit code of 127 from a PreToolUse hook produces an error warning that the hook's check may not have run. These changes belong to Claude Code 2.1.326, which also made a PreToolUse hook's `updatedInput` rewrite take effect in more cases when several hooks answer the same tool call.